**Can someone show me what a filled-in intent.md looks like?**

Anthropic's AI-native SDLC playbook gives this example of the Markdown proto-spec:

```markdown
# Intent: claims status self-service
Author: J. Ortiz (claims operations). Status: draft.
## Problem
Customers phone the contact center to ask where their claim is.
Handlers spend roughly a third of call time on status-only queries.
## Proposed outcome
Customers see claim status, next step and expected date in the portal.
## Affected users and systems
Claims handlers, portal team, claims-core API.
## Constraints
No new PII in the portal session. Existing authentication only.
## Open questions
Do third-party loss adjusters need access too?
```

The title comes first, followed by one line that gives the author and the status. Five sections make up the rest: Problem, Proposed outcome, Affected users and systems, Constraints, and Open questions.